The prune gave the largest saving on the long variant of Anthropic's triage job, run on Claude Sonnet 5 on August 19, 2026. The baseline, with prompt caching and input trimming (image resizing and tool search) and no context lifecycle lever, cost $1.09 USD a run. Adding the prune cost 39% less, and adding compaction cost 32% less. Context editing cost 4% more, which Anthropic counts as no change because it is under 10%. Each lever was added alone, and each cost is the mean of three runs.